**Q: We've pinned the Anthropic TypeScript SDK at 0.137.0. Is moving to 1.0.0 just a cosmetic version bump, or should we expect something to break?**

Treat it as a real major upgrade. Version 1.0.0 of the Anthropic TypeScript SDK, released on 2026-10-21, added support for a new API version, also named 2026-10-21, and the release marked that change as breaking. Test your integration against 1.0.0 before you roll it out.

The same release also brought two additions to list spend limits: a `workspace_id` filter and the `usage_tier` scope type. Code that needs either of those has to be on 1.0.0 or later.